**Q: I'm getting `Server process has exited` from the Ruby MCP tutorial client, and once I saw `Failed to write to server process`. I figured my Anthropic API key was bad. Is that the cause?**

Look at the server instead of the key. In the Ruby client from the Model Context Protocol (MCP) "Build an MCP client" tutorial, both messages call for the same two steps. Check the server path that you passed to `client.rb`, and then run the server command directly, without the client, to see whether the server starts.

If the path is in doubt, try an absolute path. The error associated with the API key is a different one, `Anthropic::Errors::AuthenticationError`, which calls for checking that `.env` holds a valid `ANTHROPIC_API_KEY`.